**Q: Ran an edited history against Claude Opus 5.5 and got an empty array back, no error. So I'm safe?**

An empty array proves nothing. To probe enforcement of the Claude API's preserved-thinking check, send the model your code targets one of its own histories, edited so that a `thinking` block follows the edit. Include the `thinking-binding-controls-2026-08-01` beta header and omit `prefix_mismatch_behavior`. Read the outcome like this:

- A 400 that the same request with unedited history doesn't get: the request got the error.
- `thinking_mismatch_allowed` entries: the blocks failed the check, but no error was returned.
- An empty array where those entries would appear: inconclusive.

On Claude Opus 5.5 with the field unset, one result promises nothing about later requests.